`blockedMarketplaces` in Claude Code was the subject of a security fix in version 2.1.119: it now correctly enforces `hostPattern` and `pathPattern` entries. The same release changed plugin auto-updates. A plugin that is pinned by another plugin's version constraint now auto-updates to the highest git tag that satisfies the constraint.